**What a modelPicker list can contain, and how it relates to the built-in lineup**

In Claude Code, the `modelPicker` setting defines an ordered, labeled set of models for the `/model` list. Its entries can include Amazon Bedrock model IDs and Google Cloud model IDs. The curated set can be applied in one of two ways: it can be added to the built-in lineup of models, or it can replace that lineup. Both options are open to the organization that configures the setting.